An administrator configuring Claude Desktop on 3P for the Claude API who wants users to log in with Claude Console chooses **Interactive sign-in**. One who has a fixed key chooses **Static API key** and types the key into **Claude API key**. One who uses a credential helper, an executable that fetches a short-lived credential at runtime, chooses **Helper script** and supplies the full path to it. These three choices are the options of **Credential kind**, found in the window at **Developer > Configure Third-Party Inference…** once **Inference provider** is **Claude API**.